**Python example for browser + computer toolsets in one tool runner?**

Open both beta toolsets in a single `with` statement and list them in `tools`. `MyBrowser` and `MyDesktop` are driver classes you write to operate the browser and desktop. You also supply `backend`, `display`, `url_policy` (your check before `navigate`) and `confirm` (your approval callable). `client` is your Python SDK client.

```python
with (
    MyBrowser(backend, url_policy=url_policy) as browser,
    MyDesktop(display, confirm=confirm) as desktop,
):
    runner = client.beta.messages.tool_runner(
        model="claude-opus-5-6",
        max_tokens=1024,
        tools=[browser, desktop],
        messages=[
            {
                "role": "user",
                "content": "Copy the heading on example.com into the open text editor.",
            }
        ],
        stream=True,
        run_tools_eagerly=True,
    )
    for stream in runner:
        print(stream.get_final_message())
```

Iterating over the runner yields streams, and `get_final_message()` gives each one's message. Setting `run_tools_eagerly=True` means a tool call can begin while Claude's response is still arriving.